Fatima's company reaches Claude through Google Cloud (Anthropic managed). She found a snippet that requests a Verification Portal link for a customer from `api.anthropic.com`, and she needs the equivalent address for her setup.

The Create Action URL endpoint is available on Google Cloud (Anthropic managed) under `claude.googleapis.com`, with her project in the path and the location `global`. The body stays `{"action": {"type": "enroll_end_user"}}`, and the request still sends `Content-Type: application/json` and `anthropic-version: 2026-10-21`.

```bash
curl https://claude.googleapis.com/v1/projects/$ANTHROPIC_GOOGLE_CLOUD_PROJECT/locations/global/claudeOrganization/invoke/v1/user_profiles/$USER_PROFILE_ID/action_urls \
    -H 'Content-Type: application/json' \
    -H 'anthropic-version: 2026-10-21' \
    -H "Authorization: Bearer $(gcloud auth application-default print-access-token)" \
    -d '{"action": {"type": "enroll_end_user"}}'
```

Here `$USER_PROFILE_ID` holds the `uprof_...` ID of the customer's user profile, and the path ends in the same `/v1/user_profiles/$USER_PROFILE_ID/action_urls` segment as the direct call.